Organization switching, meaning a change of organization within a signed-in Claude Console session, is unavailable for Claude Platform on AWS. Reaching a different organization takes a fresh sign-in. Sign out of the Claude Console, then authenticate again through the AWS Console, this time with the IAM role for the AWS account of the organization that you want to open.